**Forum Thread: Getting Tool Inputs out of a Streamed Reply in C#**

**Question.** I stream with the Claude API C# SDK and need the tool inputs, the stop reason and the usage at the end. My plan is to buffer the deltas, join them and rebuild those values myself. Is there a cleaner way? Some of my calls go through `client.Beta.Messages`.

**Accepted answer.** Drop the buffering. Deltas are the incremental pieces of a reply, and the SDK already turns them into a final `Message` that carries content, tool inputs, stop reason and usage. Read those values from that object.

How you obtain it depends on whether you care about the events themselves. If the finished message is all you use, one line is enough:

```csharp
var message = await client.Messages.CreateStreaming(parameters).Aggregate();
```

If you also act on events along the way, collect them with an aggregator, the SDK helper that gathers events while you read:

```csharp
var aggregator = new MessageContentAggregator();
await foreach (RawMessageStreamEvent streamEvent in client.Messages.CreateStreaming(parameters).CollectAsync(aggregator))
{
    // react to streamEvent
}
Message message = aggregator.Message();
```

Choose one of the two for any given stream. Using both means passing over the stream twice, and every pass sends a new request.

On your beta calls, the aggregator type changes. `MessageContentAggregator` appears above because that code uses the non-beta `client.Messages`. For streams created through `client.Beta.Messages`, collect the events with `BetaMessageContentAggregator`.